**Q: Which plan do I need for the Code tab in the Claude desktop app? Does my Anthropic Console API key count?**

The standard setup, where you install the Claude desktop app and start a Claude Code session in its **Code** tab, needs a Pro, Max, Ultra, Team, or Enterprise subscription. If clicking **Code** brings up a prompt to upgrade, subscribe to a paid plan first.

An Anthropic Console API key or a third-party provider follows a different path. The desktop app handles those as a separate exception among the features that require a Claude subscription. Look up that exception for the desktop app before you begin, because the standard getting-started steps assume one of the five subscriptions.